A developer at a car-wash membership app is building mailbox rules and wants to know every kind of safety message that the agent server can send. The app runs on self-hosted Claude Managed Agents, where risk detection reviews agent sessions and assigns risk levels.

If email is set up, two events produce a message:

1. A daily check finds new **High risk** sessions.
2. Risk detection pauses an agent.

Two kinds of session never reach the inbox. **Medium risk** sessions are flagged, but no email is sent for them. Sessions that an administrator has dismissed with **Dismiss session** aren't emailed either.

Two mailbox rules are therefore enough for these messages. Because Medium risk sessions generate no mail, the developer can't find them with a rule and needs to look at the flagged sessions directly.